**Async tools and the unapproved refund**

Async tools in Claude Managed Agents (beta) let the agent call tools from scripts and keep working while a call waits. Applied to refunds, this creates a gap. The agent asks a person to approve a refund, that call waits for a reply, and the agent carries on. Unless something else holds the refund back, the payment can leave before anyone has answered the request.